**Plain JavaScript between agent calls**

A Claude Code dynamic workflow script is written in JavaScript, and ordinary code can sit between its `agent(prompt, options)` calls. That code handles filtering, deduplication, merging, and loops. It is exact, it runs instantly, and it costs no tokens. In a fact-check workflow, for instance, picking out only the "confirmed" verdicts to send to skeptic agents is done in this connecting code at zero token cost.